**Claude Meetings on Team and Enterprise plans: a comparison**

When Anthropic announced Claude Meetings on November 12, 2026, the beta was starting to roll out on two plans, Team and Enterprise. The product adds Claude to video calls as a participant. Google Meet was the supported platform at that date, and Anthropic said other video conferencing platforms were coming soon. The two plans differ mainly in their defaults.

| Question | Team plan | Enterprise plan |
|---|---|---|
| Can people invite Claude to meetings? | Yes, by default; an admin can turn it off | Once an admin turns it on, for all or part of the organization |
| Can Claude join calls with outside guests? | Yes, by default; an admin can turn it off | Not until an admin allows it |

On Enterprise, the outside-guest rule also applies after a call has begun. Until an admin allows such calls, Claude leaves if someone from outside joins partway through.

Beta pricing is the same on both plans. Claude's notes and transcripts cost nothing during the beta, and neither do its answers in calls, with one exception: an answer that uses one of the connected tools counts toward the plan's usage. Docs, whiteboards and other artifacts that Claude makes in a call have their own end date and are free through February 10, 2027.